The cloud lead at a construction-estimating company has let Anthropic reach an S3 bucket and a KMS key for the firm's bid-summary tool. He is curious about who has used that access and wonders where the record is.

With Enterprise Frontier Safeguards (EFS, in beta) on Claude Platform on AWS, the answer is in his own logs, in AWS CloudTrail. There are two things to inspect:

- **Bucket:** In **Event history** in `us-east-2`, whatever the bucket's region, each `AssumeRole` call into the IAM roles that setup created should come from the Anthropic AWS account named in the setup file. The Claude Console's setup files name `804820989669`.
- **Customer-managed key:** `Encrypt` or `Decrypt` calls from outside his team should show `userIdentity.invokedBy` as `aws-external-anthropic.amazonaws.com`.

If he finds another caller on either resource, he should contact the Anthropic account team.